**Do I need `continueOnBlock` for prompt hooks on failed tool calls or task events in Claude Code, or does Claude keep going anyway?**

For three cases the setting makes no difference, because the turn continues either way when a prompt hook (`type: "prompt"`) returns `ok: false`:

- `PostToolUseFailure`: the reason is returned to Claude as a tool error.
- `TaskCreated`: the reason likewise comes back as a tool error.
- `TaskCompleted` on a `TaskUpdate` call: Claude receives the reason as the tool result.

`TaskCompleted` has a second case to watch. When it fires at the end of a teammate's turn, `continueOnBlock` does matter: by default the teammate goes idle, and only `continueOnBlock: true` keeps it working.